In TypeScript and PHP, `pushMessages()` and `setMessagesParams()` come with a rule for the Claude SDK tool runner (beta): never use either one to make a `schema_enforcement_failed` turn the last message. That stop reason, which models later than Claude 5.5 can return, flags a rare response that doesn't match your schema. The runner, which executes tools on your behalf, leaves such a turn's calls alone until you add the turn as the final message, and then it runs them. A TypeScript loop can skip the turn like this:

```typescript
for await (const message of runner) {
  if (message.stop_reason === "schema_enforcement_failed") {
    // Leave this turn out of the runner's messages.
    continue;
  }
}
```